**Our blocker has gone quiet for now. Can I flip the project back to Green? And when am I supposed to change colors at all, going by Anthropic's product-management plugin?**

A quiet blocker isn't enough. The plugin's stakeholder-update skill, which rates projects Green (On Track), Yellow (At Risk) or Red (Off Track), says to return to Green only when the risk is genuinely resolved, not merely paused.

For the other directions, Yellow comes at the first sign of risk, without waiting until you are sure things are bad. Red comes once you have exhausted your own options and need escalation. Whenever the status changes, the skill asks you to record what changed, in a form such as "Moved to Yellow because [reason]".